**We pushed `OTEL_EXPORTER_OTLP_ENDPOINT` through our MDM profile, yet telemetry still flows through the Claude apps gateway. MDM is managed settings, so shouldn't it count?**

It doesn't count for direct export. For sessions signed in through `/login`, Claude Code sends a signal straight to a collector only when the endpoint comes from the gateway itself. The same variable in an MDM profile or a local `managed-settings.json` leaves exports on the gateway relay. Move it to the `env` block of a gateway managed policy.

Also confirm that `otelHeadersHelper` isn't set in any settings source, whether by you or by the developer. Claude Code checks the endpoint before exporting, and when a check fails, that signal stays on the relay. Developers need Claude Code v2.1.265 or later.